**MCP is not exclusive to Claude**

The Model Context Protocol (MCP) is an open-source protocol and is not limited to Claude. Anthropic's article "What is Model Context Protocol?", published October 31, 2025, says that Claude pioneered adoption of MCP and that other AI providers have since adopted the same protocol. The result, according to Anthropic, is that anyone can connect to the same ecosystem of MCP servers, the components through which applications offer their tools and data to AI.